**Q: Is there a script that replays the sample conversations for the entertainment example in anthropics/commerce-agents, so I don't have to type them?**

There is: `scripts/smoke_chat.py`. Pass the vertical name to run the three sample storefront turns from the ACME Tickets README, which ask about seated tiers for The Headliner's Friday show, request a breakdown of the lower bowl price, and hold two lower bowl tickets. Add `--merchant` for the portal's sample turns.

```bash
scripts/smoke_chat.py --vertical entertainment
scripts/smoke_chat.py --vertical entertainment --merchant
```

In the portal sequence, the third turn, "Good — apply the release.", applies nothing until the change is approved on its preview card, and the last two turns follow that approval.